"Which columns need a fallback?" asks a developer at a language school who is building a what's-new page for teachers from the school's Claude Enterprise plugin data. He wants the page to stay readable if the school's own encryption key goes offline.

With a customer-managed encryption key, the Plugins API encrypts a version's files plus five of its fields. While the key is unavailable, those five come back as `null`, and every other field is returned as usual. In Python, the set to guard is:

```python
ENCRYPTED_FIELDS = {
    "display_name",
    "description",
    "manifest_version",
    "release_notes",
    "components",
}
```

His page leans on `display_name` and `release_notes`, so both need placeholder text such as "temporarily unavailable". Columns drawn from fields outside that set need no special handling for a key outage.